Tomás saved the `opus` alias in Claude Code and expects it to give him Opus 5.6. Since he enabled quicker replies, each new terminal session opens on Opus 5.5, while his background session stays on Opus 5.6 and runs no faster.

Both results come from fast mode, the higher-cost, lower-latency setting toggled with `/fast`. On the Anthropic API, including subscription plans, fast mode isn't generally available for Opus 5.6, so Claude Code uses Opus 5.5 where it can. New terminal, VS Code and Agent SDK sessions start on Opus 5.5 at fast mode pricing when the account's default model or a saved `opus` alias would have started them on Opus 5.6. That holds until you select Opus 5.6 yourself.

Background sessions are the exception. They don't switch to Opus 5.5, so Opus 5.6 runs at standard speed there.